**Java and PHP both use camelCase, and C# and Go both capitalize, so the Claude Managed Agents networking fields come in just two spellings beyond Python's. Correct?**

That holds for two of the three fields, but the MCP one breaks the pattern. For environment networking in Claude Managed Agents (beta), `allowed_hosts` and `allow_package_managers` pair up as you describe, whereas `allow_mcp_servers` is spelled differently in each of the four SDKs.

| Python | Java | PHP | C# | Go |
| --- | --- | --- | --- | --- |
| `allowed_hosts` | `allowedHosts` | `allowedHosts` | `AllowedHosts` | `AllowedHosts` |
| `allow_package_managers` | `allowPackageManagers` | `allowPackageManagers` | `AllowPackageManagers` | `AllowPackageManagers` |
| `allow_mcp_servers` | `allowMcpServers` | `allowMCPServers` | `AllowMcpServers` | `AllowMCPServers` |

PHP and Go write `MCP` in full capitals, while Java and C# write `Mcp`.